# Worked example: retiring an old credential that lives in Azure Key Vault

An operator runs self-hosted Claude Managed Agents with the optional secret manager feature, which the hosted service doesn't offer. With it configured, each new vault credential has its secret written to the operator's own secret manager, here Azure Key Vault, and not to the server's database. A vendor contract has ended, and the operator wants to retire the vendor's credential.

**Step 1: archive the credential.** The request succeeds. On hosted Claude Managed Agents that would settle the matter, since archiving a vault or a credential there purges its secrets. A self-hosted server gives no such guarantee.

**Step 2: read the server log.** If deletion in the secret manager fails, the archive or delete request still reports success. The operator searches the log for a failed removal that carries the credential's ID and, in this case, finds one.

**Step 3: delete the secret by hand.** After a failed removal, the cleanup falls to the operator, who deletes the leftover secret in Azure Key Vault.

**Step 4: account for the recovery period.** Some secret managers retain what has been deleted. In Azure Key Vault, as in AWS Secrets Manager, a deleted secret stays recoverable until its recovery period is over. The operator notes in the ticket that the secret can be recovered until then.

Step 4 would have applied even with a clean log. A failed deletion and a secret manager that keeps deleted secrets are two separate ways for a secret to outlast its credential, and archiving a whole vault is subject to both.